The "JWT" app type on the Zoom Marketplace, used for REST API access, is deprecated. The `build-zoom-rest-api-app` skill in the partner-built Zoom plugin (anthropics/knowledge-work-plugins) tells developers to migrate to Server-to-Server OAuth, where a token is obtained from an account ID, client ID and client secret. JWT token signatures used in the Zoom Video SDK are not affected.

```javascript
// OLD (JWT app type - DEPRECATED)
const token = jwt.sign({ iss: apiKey, exp: expiry }, apiSecret);

// NEW (Server-to-Server OAuth)
const token = await getServerToServerToken(accountId, clientId, clientSecret);
```